While skimming yesterday's logs, a developer at a language school finds one line about a failed secure connection. Teachers haven't complained, and Claude still answers from the lesson plan tool. Is something about to break?

The school reaches that Model Context Protocol (MCP) server through an MCP tunnel in Claude Enterprise, and the line is `tls handshake failed` in the tunnel proxy's log. Frequency decides what it means. A lone occurrence during a reconnect is expected. If the line comes back for each request, Anthropic is rejecting the proxy's certificate.

In the repeating case, check four causes: the certificate authority (CA) isn't active on the tunnel, the route name has an underscore, the server certificate expired, or your own certificate misses a requirement. On a research preview tunnel, this guidance holds only for release 3.0.0 or later.